A Claude Enterprise admin who raises a member's limit with `POST /v1/organizations/spend_limits` leaves that member's pending increase request as it was, because a direct set does not transition it. The Spend Limits API offers a different call for the case where the request should be resolved. That call writes the very per-user spend limit row that a direct set would write, and it also settles the request with approval. It is the approve endpoint, `POST /v1/organizations/spend_limit_increase_requests/{id}/approve`.